Three trips were sold last week, and the operations coordinator at a travel company still doesn't know whether the hotels and the coach firm have accepted the bookings. Some replied, some stayed silent, and the details that did arrive are not yet written down.

The confirm-with-suppliers skill of the itinovo CRM plugin, listed in the Claude marketplace, addresses this. The plugin lets users work on itinovo, a CRM for travel agencies, tour operators and DMCs, by talking to Claude. According to the listing, the skill does three things. It asks suppliers to confirm the services of sold trips in itinovo, it chases the answers still missing, and it records what a supplier confirmed.

The recorded details are the code, price, option, cancellation terms and payment dates. The skill concerns trips already sold, which matches the coordinator's three bookings.